Months after locking down work accounts, the Claude Enterprise Owner at a biotech startup still relies on an old screenshot to remember which services are covered. His research team has just adopted a tool that isn't in the screenshot, and he wants it covered too.

The setting in question is "Restrict verified-domain connectors to your enterprise," which stops Claude accounts outside the organization from connecting supported services with an email address on a verified domain. It applies to a specific list of connectors, including Gmail, Slack, Box and Linear. He can view the current list in Organization settings > Organization and access, so the screenshot can go. If the team's new tool is missing from that list, he can contact Anthropic's support team to request additional connectors.